When Ben first added his e-commerce repository to a Claude project, he selected only the checkout folder. His work has moved on to shipping calculations, and he's about to create a second project just to load a different folder.

A second project isn't needed. Claude's GitHub integration lets him change which files and folders Claude reads from a repository already in a project:

1. Open the project.
2. In the project knowledge, select the repository.
3. Select the files and folders Claude should read, such as the shipping folder.
4. Select **Update**.

**Update** changes the selection of files. It is a separate control from **Sync now**, which fetches the repository's latest changes.